A response with no tool call doesn't end the work when async tools on the Claude Messages API are in use, because a call answered earlier as running may still be in progress. The application saves the response and waits for a call to finish. If one does, its final result goes to Claude in a new `user` message. If nothing arrives, the loop exits. The bound on this wait is the idle limit, which should exceed the slowest tool's run time. A Python loop might define it as `MAX_IDLE_SECONDS = 1800`.